Which HTTP client carries requests to the Claude API is up to the developer in Anthropic's Rust crate `anthropic` (public beta). Picking any TLS feature brings the default client along, since each of them enables `reqwest`, the feature that supplies that client on its own without TLS. A build lacking that feature has no default client, and the program must plug one in by way of `transport`. Handing over an existing `reqwest::Client`, or tuning the default client with types from reqwest 0.13, calls for the feature `reqwest-0_13`.